**When output from an Agent Skill must not vary in structure**

If a result has to match a fixed format, as with an API response or a data format, an Agent Skill on Claude Platform should leave little room for interpretation. Two things accomplish that. The lead-in is forceful, along the lines of "ALWAYS use this exact template structure." Each section's content is also spelled out: a one-paragraph overview for the executive summary, findings that come with supporting data, and numbered recommendations that are specific and actionable. This is the template pattern, meaning a provided output format, applied at its strict level.